When one workload should move to Claude Opus 5.6 and another needs to stay under Legacy ZDR (zero data retention other than Enterprise Frontier Safeguards ZDR), and that arrangement doesn't cover the model, the two can't share a workspace. The Legacy ZDR workload keeps a separate workspace and a model with no retention requirement. The Claude Opus 5.6 workload makes its calls from a workspace with one setting switched on, which applies to everything in that workspace: 30-day retention.